**Why Claude Code in the terminal can't use a gateway yet**

Claude Code in the terminal stays locked out of an organization's gateway, or its Amazon Bedrock proxy with **Identity provider sign-in (OIDC)**, when the Enterprise Admin Console connection has the `broker` sign-in flow and browser sign-in hasn't been allowed. Separately, developers who authenticate through the identity provider depend on the admin having registered the redirect URI for the terminal. An admin can do this preparation early, including the steps to allow browser sign-in, with one held back until sign-in from Claude Code is turned on. That final step is named **Turn on both switches**.